**Blocking specific remote MCP servers for plugins (Claude Desktop on 3P)**

To stop plugins from connecting certain remote MCP (Model Context Protocol) servers in a third-party (3P) Claude Desktop deployment, an administrator lists their URL patterns in a block list. A block holds even if `allowedPluginMcpServers`, the list of permitted plugin servers, matches the same URL. It leaves two groups untouched: servers that come from the org-plugins directory on the device, and those in `managedMcpServers`. The block list is the object array `deniedPluginMcpServers`, shown in the app as Blocked plugin MCP servers and supported from version 2.16120.0. Without `parentSettingsBehavior: merge`, Claude Code managed settings usually take precedence.